The digest written by the inbox-manager skill, part of Anthropic's Small Business plugin, has seven parts in a fixed order. It opens with a one-line headline stating how much mail came in and how much needs the owner. Five groups follow: Needs you, Drafted and waiting, Handed off, Covered by someone else, and Handled. The seventh and last part is the approval prompt, a single question put to the owner.